**Q: Our proxy signs devices in with Kerberos, so nobody types a password. The built-in GitHub connector in Claude Desktop on 3P should pass through fine, shouldn't it?**

It won't. The built-in GitHub connector's server receives the proxy's address and no credential. A proxy that signs devices in with NTLM or Kerberos therefore refuses it, and the server can't prompt for a username and password either.

The workaround is a local forwarding proxy on the device that handles authentication to your corporate proxy. Cntlm and Px are two examples. Point the OS proxy settings at that local proxy, or set the `egressProxyUrl` managed configuration key to it, which requires Claude Desktop 1.44121.1 or later.